**OTLP credential variables in Claude Code managed settings**

`OTEL_EXPORTER_OTLP_HEADERS`, `OTEL_EXPORTER_OTLP_CLIENT_KEY` and `OTEL_EXPORTER_OTLP_CLIENT_CERTIFICATE` are the credential variables for Claude Code's OpenTelemetry export. Setting any of them in managed settings, the administrator's configuration for all users, has two effects on v2.1.217 or later. Claude Code removes the developer-set per-signal versions of that variable, such as `OTEL_EXPORTER_OTLP_LOGS_HEADERS`. It also removes every endpoint variable that a developer set, whether generic or per-signal, because the credentials would otherwise reach a collector that the managed settings didn't choose. Sessions exporting to the Enterprise Admin Console's collector are excluded from these rules.